A team builds an agent that reads a game studio's repository, checks the issue tracker and writes release notes. To save time, the developer plans to reuse an all-access tracker key and a personal GitHub token that can write.

On Claude Managed Agents (beta), storing a key in a vault hides its value from sandbox code but does not shrink its power. Whatever the key permits, the agent can do. The fix happens at the service that issued it: the developer gives the tracker key only the permissions this agent needs.

A mounted GitHub repository calls for the same care. Code in the sandbox can use the repository's token to fetch and to push for the entire session, so the token should be a fine-grained one with minimum permissions. Write access is warranted only if the agent must push, and this agent only reads.